A security team lead keeps a spreadsheet in which every bug is filed under a standard weakness category with a readable name. She is trying out Anthropic's Claude Security plugin for Claude Code, which puts a team of agents to work as security researchers on a codebase, and she wants to know which classification list the plugin's weakness names come from.

The plugin's third-party notices answer her. CWE stands for Common Weakness Enumeration, a catalog published by The MITRE Corporation. The Claude Security plugin maps CWE identifiers to entries of one view of that catalog, CWE-1003, which is titled "Weaknesses for Simplified Mapping of Published Vulnerabilities". It also carries the titles of those entries. To line her categories up with the plugin's, she can use the CWE-1003 view as her reference list.